An administrator who wants a newest-first inventory of the remote MCP servers a Claude Enterprise organization has added for its members calls `GET /v1/organizations/connectors`, named List Connectors in the beta Claude Connectors API. A connector that was removed never shows up in that inventory. Questions about roles go to a different call: to learn what an RBAC Role grants for a given connector, the administrator uses List Connector RBAC Roles, because List Connectors does not return role grants.